**Preserved thinking plus async tools on the Claude API: can I go back and overwrite the "running" placeholder once the real output is ready?**

Avoid that. Preserved thinking applies a prefix check to the earlier conversation, and some edits can fail it. One is editing a tool result that comes before a response containing a thinking block, which describes your placeholder if such a response followed it. Adding the wait tool entry, or editing that entry, can fail the check as well.

The normal async flow is safe. Running results (the immediate `status: "running"` answer) and late results (the output you send once the call finishes) both pass. Send the output as a late result and leave the placeholder alone. What follows a failed check depends on the model.